**A conversation about `temperature` in batch requests on the `anthropic` Python SDK 1.x**

**Priya:** After the upgrade from 0.x, `messages.create(..., temperature=0.2)` fails with `TypeError`, yet my nightly job through `messages.batches.create()` raises nothing. My type checker complains about this dict, though.

```python
params = {
    "model": "claude-sonnet-4-6",
    "max_tokens": 256,
    "messages": [{"role": "user", "content": text}],
    "temperature": 0.2,
}
```

**Marek:** Both observations are expected. `temperature`, `top_p` and `top_k` were taken out of the signatures of `create()`, `stream()` and `parse()`, their `beta.messages` counterparts and `beta.messages.tool_runner()`, so there the keyword is an error. In a batch, each request has a `params` dict. The three keys left its TypedDict, which explains the checker's warning, but at runtime the SDK forwards them.

**Priya:** Should I delete the key?

**Marek:** Deleting is the normal fix. The exception needs a visible dependence, for instance a documented determinism requirement or an A/B test on temperature, along with API version `2023-06-01` and a model that accepts the setting.

**Priya:** The job is one arm of a temperature experiment, and it sends `2023-06-01`.

**Marek:** Sonnet 4.6 accepts it, as do Opus 4.6, Haiku 4.5 and, until it retires on 2027-01-22, Opus 4.5. Older models qualify on Amazon Bedrock and Google Cloud Vertex AI while those platforms, which keep their own schedules, still serve them. Your key can stay.

**Priya:** In `extra_body`, as for a direct call?

**Marek:** No. A batch request leaves it in `params`. If the platform has retired a pinned model, pick the replacement first, because that model determines whether the setting survives.